An open-source chess-coaching library lets Claude call an engine-evaluation function. Its maintainer cannot predict where users get their Claude access, and wants to build on whichever API has automatic tool execution in the most places.

That is the Messages API with the SDK's tool runner, the helper that runs tools when Claude calls them and handles the request/response cycle. It is the only API with tool runner support on all seven listed platforms: the Claude API, Claude Platform on AWS, Amazon Bedrock, Amazon Bedrock (bedrock-runtime), Claude Models on Google Cloud (Anthropic managed), Claude Models on Google Cloud (Google managed) and Microsoft Foundry. Support covers all models and is in beta on each of them.

Managed Agents has a tool runner entry only on the Claude API and Claude Platform on AWS. The maintainer, working in Python, builds on `client.beta.messages.tool_runner` and notes the beta status in the README.